The Primary Owner at a sports-analytics company pastes an AWS KMS key ARN into claude.ai, clicks **Add**, and sees no result for ten seconds. She wonders whether the request stalled, and whether last season's work will fall under the new key.

On Claude Enterprise, adding a customer-managed encryption key (CMEK), your own key for protecting Claude data, triggers a check that can take up to 30 seconds. A ten-second wait is within that range. Success shows **Encryption key configured.**, and she then clicks **Done**. Failure shows **The encryption key couldn't be added.**, in which case she finds the cause and retries.

The key protects data written from then on, which answers her second question: coverage begins when the key is added. Because adding it turns off or changes some features for every user, she should tell her analysts which ones changed.